**We deny `unreadable` in our Inference hooks rule, so all encrypted uploads are stopped. Correct?**

No, some encrypted files report a different answer. With beta file checks in Claude Enterprise Inference hooks, each file frame tells your AI security server the result of the Microsoft Purview label read in `sensitivity_labels.type`. The `unreadable` value means that the file can hold a label and Anthropic couldn't read one, which is a different test from whether a file is encrypted.

Two cases get past a rule that denies `unreadable`. A PDF file that opens without a password normally comes back as `found`. An encrypted ZIP file normally comes back as `not_applicable`, the answer for kinds of file that Anthropic doesn't read labels from. Those uploads are decided by how your rule treats `found` and `not_applicable`.